**Quoted `@` session mentions**

A quoted session mention in Claude Code names a cross-session message target whose name contains a space, or any character other than letters, digits, hyphens and underscores. Put the name in double quotes after the `@`:

```text
@"release notes"
```

If you select the session from the typeahead, Claude Code adds the quotes for you. Session mentions require Claude Code v2.1.232 or later.